The `x-amz-content-sha256` header carries the hex SHA-256 of an AWS request's body:

```
x-amz-content-sha256: <hex SHA-256 of the body>
```

When a request on a Claude Tag federated AWS connection lacks it, Agent Proxy hashes the body before signing and refuses a body over 1 MB (1,048,576 bytes). The AWS CLI and SDKs add the header for S3 but usually not for other services. The fixes are to keep the body under 1 MB, have Claude send the header (for example with `curl`), or upload large data to S3 and pass a reference instead.